**MCP servers that survive the "disable MCP" file**

An organization deployed `managed-mcp.json` with `{"mcpServers": {}}` to turn MCP off in Claude Code, yet some administrator-supplied servers keep loading. An empty map doesn't cancel what the administrator has separately allowed next to the managed set. For a complete shutdown, no such key should be set in managed settings. That includes keys like `allowAllClaudeAiMcps`, which lets claude.ai connectors in, and the setting that hands remote servers to all users, `managedMcpServers`.